How many users does a support issue touch, and is the count rising? Are they blocked or only inconvenienced? How long has it lasted, how much annual recurring revenue (ARR) is at risk, are pending deals affected, and does a hard deadline apply? These questions correspond to breadth, depth, duration, revenue and time pressure, the five impact dimensions that Anthropic's customer-escalation skill, in the customer-support plugin, uses to measure business impact.